Sixty calls in a minute is the default budget for everything a Claude Enterprise organization fetches from the Claude Enterprise Analytics API. A backfill that pulls 40 pages of cost data in one minute leaves 20 requests in that minute for skill usage, connector usage, and all other endpoints, whichever key sends them. This cap is the API's rate limit, and it belongs to the organization as a whole. When the default is too low, the Anthropic account team is the contact for discussing a change.